**Q: I suspect a hook in our repo's .claude/settings.json won't fire if someone launches Claude Code from a subdirectory. Am I right, and where should hooks go instead?**

You're right. Anthropic's AI-native SDLC playbook warns that a hook in project settings doesn't run if Claude starts in a subfolder. Hooks are scripts that run before Claude acts and can allow, ask or block, and the playbook splits them between two locations. Team hooks go in .claude/settings.json, kept in git. Non-negotiable hooks go in managed settings owned by the platform or IT admin, where individual engineers cannot switch them off. Given the subfolder behavior, any gate that must always hold belongs in managed settings.